An organization's Claude Code features gain the ability to act on a GitHub account's repositories through an App installation when that installation is linked, and they lose it when the installation is unlinked. This holds for both the Claude GitHub App and the Claude Approvals GitHub App, and the account can be a GitHub organization or a user account with the App installed. In the Compliance API feed (`GET /v1/compliance/activities`), the two events are `github_app_installation_linked` and `github_app_installation_unlinked`.